# Export deadlines for Compliance API data: a timing guide

Most Claude Compliance API integrations need no archive: they call the API when data is wanted and keep no parallel copy. An export becomes necessary when data must last longer than its retention period or survive deletion. The API cannot return content that retention has removed or that has been deleted, so each exception comes with a moment by which the copy must exist. Four common exceptions fall into three kinds of deadline.

**Deadline type 1: at ingestion**

- *An audit or legal-hold horizon over 6 years for activity metadata or local session transcripts.* Write Activity Feed pages and local session transcripts (sessions on users' machines) to your archive while ingesting them.
- *Chat content or remote session transcripts that must remain after deletion, as under a legal hold.* Copy chat, file, artifact and remote (cloud) session content as it arrives. Waiting is unsafe, since deleted content is unavailable through the API.

**Deadline type 2: before a window closes**

- *An eDiscovery horizon longer than the organization's claude.ai content-retention policy.* Export chat and file content before the retention window expires.

**Deadline type 3: before your own request**

- *A workflow that may hard-delete content through a Compliance API `DELETE` endpoint, for instance to enforce data loss prevention rules.* Fetch and archive the target first. The deletion is permanent, and no recovery window follows it.

**Two more cases.** A finite custom conversation retention period requires exporting local transcripts that must outlast it before they expire, and Claude Tag transcripts that must be kept should be archived at ingestion.

When none of these conditions holds, stay with on-demand retrieval.